"Trello" is the correct way to record a connected tool in a small business owner's saved profile, and "small-business:trello", the registration name, is never used. Locale values follow standards: a two-letter ISO 3166 code for the country, the ISO 4217 code of the invoicing currency, and a day plus month, such as 31 December, for the financial year end. These formats apply to the `## Business context` block that Anthropic's Small Business plugin defines in its `smb-onboard` skill.